Pricing modifiers on Claude Platform stack with one another. The prompt caching multipliers, which price cache writes and reads relative to base input, combine with the Batch API's 50 percent discount and with data residency pricing, the 1.1x factor for US-only inference on Claude 4.6 and later models. Fast mode, the premium option for higher output speed, acts as a starting price: caching multipliers and the data residency multiplier both apply on top of it. Fast mode itself is not available with the Batch API.